**What does a complete zod-based tool look like in an MCP App view?**

I learn best from working code. How would Claude add an item to a list in my app's UI?

**Answer:** This TypeScript view script registers an app tool, `add_item`, before connecting:

```ts
import { App } from "@modelcontextprotocol/ext-apps";
import { z } from "zod";

const app = new App({ name: "Shopping list", version: "1.0.0" });

app.registerTool(
  "add_item",
  {
    title: "Add item",
    description: "Add an item to the shopping list that is open in this view.",
    inputSchema: z.object({ name: z.string().describe("The item to add") })
  },
  async ({ name }) => {
    const item = document.createElement("li");
    item.textContent = name;
    document.querySelector("#items")?.append(item);
    return { content: [{ type: "text", text: "Added " + name + "." }] };
  }
);

await app.connect();
```

Put `<ul id="items"></ul>` in the view's HTML and bundle the script. You need `@modelcontextprotocol/ext-apps` 1.7.0 or later and zod 4.2 or later. App tools aren't available in every organization or conversation.